An engineer named Tomas was writing an internal wiki page listing what leaves an employee's laptop when they chat with Claude about files in their project folders. His company uses Claude Desktop on 3P, meaning Claude Desktop set up with a third-party inference provider, and that provider is Microsoft Foundry.

His list needs an entry for Manual mode. On Claude Desktop 19.39161.1 or later, a Manual mode session in the Claude tab asks the provider to review Claude's shell commands and sub-agents. Each request of such a session describes the session to the provider, with details such as folder paths and a user name. This applies even where `autoModeEnabled` is `false`, and Claude Desktop has no setting that stops the review. Tomas therefore records folder paths and a user name as details that Microsoft Foundry receives from those sessions.